**One edit that affects every channel using a repository**

A teammate with write access to a GitHub repository can change the guidance and skills that Claude receives in all sessions working in it, across any Slack channel. This follows from how Claude Tag loads files stored in the repository. The files in question are the root `CLAUDE.md`, `.claude/CLAUDE.md`, the rules matching `.claude/rules/*.md`, and the skills under `.claude/skills/`.